An hour into debugging a payment bug with Claude Code in her terminal, Noor has to leave for an appointment. She considers pasting a summary into a note on her phone and explaining everything again in a new chat.

She doesn't have to. Typing `/remote-control`, or `/rc`, in the running CLI session starts a Remote Control session that carries over the current conversation history, so she can continue from the Claude app or claude.ai/code:

```text
/remote-control
```

An argument sets a custom session title:

```text
/remote-control My Project
```

The `--verbose` flag is not available with this command. Claude keeps running on her laptop, so it has to stay on with the `claude` process alive. Remote Control is available on Pro, Max, Ultra, Team, and Enterprise plans, and API keys are not supported.